**Q: New to this. Once the assessment is done, how does Anthropic's prior-auth-review-skill get to a final decision and a letter?**

That work belongs to Subskill 2, Decision & Notification, which Claude carries out by following `references/02-decision-notification.md`. It loads the assessment produced by Subskill 1 (Intake & Assessment), has the recommendation confirmed or overridden, generates content specific to the decision, creates a provider notification letter, and documents the audit trail. Two files come out of it: `waypoints/decision.json`, which holds the final decision, and `outputs/notification_letter.txt`, the letter to the provider. The skill, part of the anthropics/healthcare repository, estimates 1-2 minutes for this stage of the prior authorization review.